`SessionStatusChanged` is the event through which the example `ZoomSDKManager` C++/CLI wrapper reports Zoom session events to C#, in the Zoom plugin's guide "SDK Wrappers and GUI Integration" (Anthropic's knowledge-work-plugins repository). Its type is the managed delegate `SessionStatusChangedHandler`, which takes a status and a message. A bridge method, `OnSessionStatusChanged`, raises the event from native callbacks.

```cpp
public delegate void SessionStatusChangedHandler(String^ status, String^ message);

event SessionStatusChangedHandler^ SessionStatusChanged;

void OnSessionStatusChanged(String^ status, String^ message) {
    SessionStatusChanged(status, message);
}
```